**Q: `http.fetch` hook in a Claude Code mod: how do I tell Claude Code's traffic from a mod's?**

Look at `next.origin`. When it is `{ plugin: 'engine', tier: 'core' }`, the request is one of Claude Code's own, such as a model request. It did not come from a mod (a plugin that hooks Claude Code events) calling `$.http.fetch`.

```js
// inside a JavaScript http.fetch hook
const isOwnRequest =
  next.origin.plugin === 'engine' && next.origin.tier === 'core'
```

Two conditions decide whether you see these events at all. They need Claude Code v2.1.321 or later. And in sessions where the built-in guard is loaded, such as on a Team or Enterprise login, your hook doesn't receive them unless your mod counts as your organization's.